To learn what share of a Claude API response's billed output was spent on reasoning, a developer reads two numbers from the `usage` object. Consider this one:

```json
"usage": {"input_tokens": 64, "output_tokens": 505, "output_tokens_details": {"thinking_tokens": 163}}
```

The 163 is contained within the 505 and is not added on top. The larger figure, `output_tokens`, is what gets charged, and it includes the complete thinking, which explains why counting the displayed text gives a different result. The smaller figure is `output_tokens_details.thinking_tokens`.